`headers` is the field that defines a `bearer` Bundle credential in the Claude Tag API (beta, Claude Enterprise organizations only). It lists the HTTP headers to add to Claude's request, and each one replaces any header with the same name. Every entry has a required `name` and a required, secret `value`. The `value` is the header's whole value, scheme included, with no space at the start or end.

```json
{
  "auth": {
    "type": "bearer",
    "headers": [
      {"name": "Authorization", "value": "Bearer YOUR_TOKEN"}
    ]
  }
}
```